**Database tools in Natoma: which ones are listed?**

Eight tools on Natoma's listing in the Claude marketplace deal with databases and collections:

- list-collections
- list-databases
- collection-indexes
- Collection-schema
- find
- insert-many
- collection-storage-size
- aggregate

The spelling is worth copying exactly. The multi-word names in this group are joined with hyphens, and Collection-schema is written with a capital C while the other seven are all lowercase. Natoma is a plugin that, according to its listing, connects Claude to internal tools, enterprise apps and data, and these eight tools appear there alongside Jira tools and user and group tools.